Seeing `enabled` in Amazon Bedrock can suggest that setup is finished, but the value may appear while the feature is still not live. For Enterprise Frontier Safeguards (EFS), in beta on Bedrock, the deciding question is whether your own Amazon S3 bucket has been connected. With no bucket of yours connected, EFS is not live, whatever status Bedrock reports.